**Editing a file after the earlier read was trimmed away**

To keep long sessions small, Arjun's editor integration removes old tool results from the conversation. Afterward the agent has trouble changing a file it had already opened, and Arjun works around this by having the file read a second time.

The Claude Agent SDK for TypeScript addressed this in version 0.2.83 with the `seed_read_state` control subtype, a kind of control request that the host application sends. It seeds `readFileState`, the record of which files were read, with an entry of this shape:

```ts
{path, mtime}
```

Here `path` is the file's location and `mtime` is its modification time. Once the state is seeded, the `Edit` tool works even though the originating `Read` was removed from context. Arjun sends `seed_read_state` for files whose reads he has trimmed.